**Request form and response form of web_fetch URL sources in Claude Managed Agents**

The Claude Managed Agents beta API describes the URL sources of the `web_fetch` tool with two related types. Both state which sources contribute URLs that the tool may fetch, and they differ in how they express a value.

| Point | Setting the value | Reading the value |
|---|---|---|
| Type | `BetaManagedAgentsWebFetchURLSourcesParams` | `BetaManagedAgentsWebFetchURLSources` |
| A key nobody set | Defaults to "all" | Is null, and allows every URL from that source |
| Form of the user message setting | String or object | Object |

In `BetaManagedAgentsWebFetchURLSourcesParams`, every key narrows one source when `web_fetch` is limited to URLs the model has already been shown in the conversation. Those URLs come from a user message, a custom tool's result, or an earlier `web_search` or `web_fetch` result.

Whether URLs written in user messages may be fetched is governed by `BetaManagedAgentsWebFetchURLSourceUserInputParams`. It takes four spellings: "all", "none", `{"type": "all"}` and `{"type": "none"}`. The two strings belong to `BetaManagedAgentsWebFetchURLSourceShorthand`, the short way to write a `url_sources` value whose only field is its type. The string "all" has the same meaning as `{"type": "all"}`, and "none" has the same meaning as `{"type": "none"}`.

Because responses use the object form, a client that sends "none" for user messages should expect to read back:

```json
{"type": "none"}
```

A null key in `BetaManagedAgentsWebFetchURLSources` carries the opposite meaning from that object. It records that the key was not set, and every URL from that source is allowed.